**Message threads: the rule for refusals and its exception**

Message threads on the Claude API follow a short rule when a response comes back with `stop_reason: "refusal"`: start another thread. Developers who use the SDK's thread helper don't write this step themselves, since the helper performs it. The rule has an exception, which is a declined summary, the case where safeguards refuse the compaction call that writes a summary.